# Code review: a Claude Code `PreToolUse` hook that exits 1

This command hook is meant to stop Bash commands that begin with `rm`. `PreToolUse` fires before a tool call, and the hook reads the event's JSON on stdin.

```bash
#!/bin/bash
input=$(cat)
command=$(jq -r '.tool_input.command // ""' <<<"$input")

if [[ "$command" == rm* ]]; then
  echo "Blocked: rm commands are not allowed" >&2
  exit 1
fi
exit 0
```

**Finding: `exit 1` doesn't block.** With nothing on stdout, any code besides 0 and 2 is a non-blocking error, so the `rm` call proceeds and the terminal transcript shows `<hook name> hook failed`. Failing to start has the same effect. The call would stop only if this hook's failure blocked the action, as it does with `onFailure` set to `"block"`.

**Fix: change `exit 1` to `exit 2`.** That makes the run a blocking error, and Claude Code prevents the call, using the stderr message as the reason. The block holds even if stdout later carries plain text, malformed JSON, or JSON that fails schema validation.

**Two cautions if JSON output is added later:**

1. Schema-valid JSON combined with exit 1 makes Claude Code disregard the exit code and count the run as a success, so only the fields decide. A hook whose failure blocks the action is the exception, because that run counts as a failure.
2. Schema-valid JSON combined with exit 2 is still read, but it can't release the call. Neither a `permissionDecision` of `"allow"` nor `continue: false` unblocks a `PreToolUse` call that exited 2.

Exit 0 is the intended code for a hook that decides through JSON.